**Design note: a live preview and a final record for tool calls**

*Context.* Our Ruby service streams Claude API requests through the Anthropic Ruby SDK with `client.messages.stream`, passing tool definitions in `tools:`. Operators want to watch a tool's input being written, and the service needs the complete input and the token count once the reply ends.

*Decision.* The two needs read from different places on the same stream.

The preview uses `stream.each`. On a new stream created with `tools:`, that method yields the raw events together with helper events. Tool input is delivered as fragments, and each `Anthropic::Streaming::InputJsonEvent` exposes one through `partial_json`. The preview only prints them.

The record uses `stream.accumulated_message`, which waits for the end of the stream. Its tool-use blocks hold the input already parsed, and its usage is final.

```ruby
# tools holds the service's tool definitions
stream = client.messages.stream(
  model: :"claude-opus-5-6",
  max_tokens: 64000,
  tools: tools,
  messages: [{ role: "user", content: "Find flights from Oslo to Rome" }]
)

stream.each do |event|
  print(event.partial_json) if event.is_a?(Anthropic::Streaming::InputJsonEvent)
end

message = stream.accumulated_message
message.content.each do |block|
  puts block.input if block.type == :tool_use
end
puts message.usage.output_tokens
```

*Rejected alternative.* We considered concatenating the `partial_json` fragments and parsing the result in our own code. The accumulated message makes that unnecessary, since `block.input` on a block whose type equals the symbol `:tool_use` is the parsed value.